**Q: I've done insurance underwriting for years, and a colleague told me Cotality's hazard tools in Claude only cover flood and fire. True?**

That's mistaken. Cotality's MCP server, listed in the Claude marketplace, has nine tools with the `hazard-` prefix, and seven of them are risk tools:

```
hazard-get_crime_risk
hazard-get_earthquake_risk
hazard-get_fire_risk
hazard-get_flood_risk
hazard-get_hail_risk
hazard-get_lightning_risk
hazard-get_wind_risk
```

Flood and fire are there, alongside crime, earthquake, hail, lightning and wind. The remaining two tools in the group are `hazard-get_building_data` and `hazard-get_geocode`, which bring the count to nine. That makes `hazard-` the largest of the six prefix groups among the server's 21 tools.